# A pairing session on the MCP tunnel proxy config

Tomás was adding his authorization server to the proxy of a Docker Compose MCP tunnel stack (a research preview feature of Claude Platform), so that Anthropic's back end could make OAuth calls through the tunnel. The proxy forwards tunnel traffic to whichever upstream servers its `routes` setting names. Mei watched his terminal.

His first edit put a dash in front of each route. The proxy exited with `cannot unmarshal !!seq into map[string]string`. "The dashes turned it into a YAML list," Mei said. "`routes` has to be a map from name to URL." He rewrote it with the `auth` entry next to the `mcp` one:

```yaml
routes:
  mcp: http://your-mcp-server:8080
  auth: http://your-auth-server:8080
```

The next start ended with `open /data/tls.key: permission denied`. Tomás had copied in a key with mode `0600`. Mei pointed out that the proxy container runs as a non-root user, and he ran `chmod 644 data/tls.key`.

Now the proxy stayed up but logged `no route for host`. They opened the tunnel detail page and found a typo in `tunnel_domain`, which has to equal the assigned domain exactly. Tomás corrected `config.yaml`, retried, and saw the same line. "That message has a second cause," Mei said. "You edited the file without restarting." He ran:

```bash
docker compose restart mcp-proxy
```

She added that any change to `routes` calls for a restart as well, and that on Helm the step is `helm upgrade`.